# On-call pocket card: the first moves after an MCP tunnel token is exposed

Keep this card for MCP tunnels in Claude Enterprise. It covers the two tunnel tokens, which the tunnel's page lists under **Setup tokens** and **Connect tokens**.

**Does this count as a leak?** Yes, if either token turned up somewhere other people can read it, or if you suspect that someone made a copy. Nobody has to prove theft first.

**Who moves first?** An Owner, meaning someone with the Owner or Primary Owner role. That person goes at once to **Organization settings > Tunnels** in claude.ai (https://claude.ai/admin-settings/tunnels) and opens the tunnel's page. The engineer who runs the tunnel stack takes every step that doesn't name the Owner.

**Which response applies?** Answer these in order:

1. Does the page show a **Beta** badge or a **Beta token**, or is the **Connect tokens** section missing? Start with the response for a research preview tunnel.
2. Could both token kinds be exposed, or something else, such as stored keys, a host or an Owner's account? Check when to respond to a compromise.

If neither applies, use the leaked-token steps.

**How is the token revoked?** The Owner matches the partial **Token** value in the right list, opens that token's three-dot menu and selects **Revoke**. Expect a disconnection: every cluster or host on a revoked connect token stays disconnected until it receives a new token.

**What follows the revoke?**

| Result | Next move |
|---|---|
| The revoke fails twice | Respond to a compromised MCP tunnel |
| Anything else | Check the certificates and tokens, without waiting for a connect token's open connections to end |